Mindsets, one of three levers in Claude Academy's AI fluency ecosystem alongside skills and access, are what people believe about AI. They cover what AI can do, what it can't do, and the place it has in a person's work. Mindsets shape whether people experiment. For that reason, a leader who understands the mindsets in an organization knows where to focus effort.